**Study cards: the agents of a dynamic workflow run**

These cards cover Claude Managed Agents (beta). A *run* executes a workflow written by the session's agent. A *thread* is a context-isolated event stream within the session. A *roster* is the set of agents to which a coordinator agent can delegate.

**Card 1.** *What can a run's thread execute?*
Either an agent named in `workflows.predefined_agents` or an agent that the workflow itself defines.

**Card 2.** *Whose configuration does a listed agent use?*
Its own. The behavior matches a roster agent receiving delegated work from the coordinator.

**Card 3.** *Where do a workflow-defined agent's prompt and model come from?*
The workflow supplies the system prompt, and the model is the session agent's.

**Card 4.** *Which tools can a workflow-defined agent call?*
It receives the session agent's `tools`, `mcp_servers` and skills. Today that means all of them, though the API makes no promise that it will stay so.

**Card 5.** *Do permission policies drop away inside a run?*
No. The tools handed to a workflow-defined agent retain their permission policies.

**Card 6.** *What happens when no agents are listed?*
Runs still have agents: the workflow defines each one that it uses.

**Card 7.** *Who opens the threads?*
The server does, creating session threads when the run's workflow calls for them. Client code has no part in it.

**Card 8.** *A translation agent has its own `multiagent` block. May another agent list it for runs?*
No. Once `multiagent` is set on an agent, with either of the two types, that agent can't go into another agent's `workflows.predefined_agents`, and it can't join another agent's roster.